A DevOps engineer turned downloads from remote hosts off in her managed profile, yet colleagues still save PDFs and images from their sessions. The same profile points the app at the company's configuration server.

Her Claude Desktop profile (5.1231.0 or later) sets `remoteFileDownloads` to `none`, but it also holds a bootstrap key. When the profile has any key other than app-behavior keys, such as an inference provider or bootstrap key, a bootstrap server or Enterprise Admin Console that leaves `remoteFileDownloads` out overrides the profile's value. The key then counts as unset, which on a device with a managed profile means `limited`.

She sets the same value in the bootstrap response:

```json
{
  "codeSurface": {
    "remoteFileDownloads": "none"
  }
}
```

An organization that uses the console sets it there. Under `none`, users can still open the files in Claude Desktop.